**Q: I'd love to point the Long-Horizon Coding Agent Demo at my own app idea. Can it build something other than its sample, and is there an easy way to get set up?**

It can. By default, anthropics/riv2025-long-horizon-coding-agent-demo builds an app called Canopy, but the agent uses the `PROJECT_NAME` variable to find build plans and configure each project, so a different name selects a different project.

For setup, the README recommends running `claude` inside the repository to get an interactive guided setup. According to the README, that session checks your prerequisites, helps you create a BUILD_PLAN.md (the project specification that tells the agent what to build), deploys the infrastructure and triggers the agent, all conversationally.